**Q: Can the data room review refresh itself every morning, even with my laptop shut?**

It can refresh daily, but the laptop matters. In Claude Cowork, ask Claude to set up a scheduled task or open **Scheduled** in the sidebar. If you've saved your review as a custom skill called `/data-room-review`, try:

```
Set up a scheduled task that runs daily at 7am during the diligence window: re-run /data-room-review against the connected data room, update the document index and issues list, and note what's new since yesterday at the top.
```

That keeps the index and issues list current. When the task uses a folder on your computer, the computer has to stay on and awake with the Claude desktop app open so Claude can access the folder.